**400 when resuming a transcript export from a saved cursor**

*Our job saves `next_page` from the Claude Compliance API local session messages endpoint and resumes days later. It now gets 400 Bad Request. Don't cursors last?*

They don't. On this Claude Enterprise endpoint, the cursors of a walk (one pass through a transcript's pages) expire 24 hours after that walk's first page. An expired cursor returns 400 Bad Request and tells you to restart without the `page` parameter. The new walk reflects the current retention boundary, so content that has aged out since won't be included.

A second cause produces a 400 too. Each cursor is tied to the session and sort order it was issued under, and using it with another session or a different `order` is rejected as an invalid cursor.